A countdown banner on an internal dashboard warns a furniture maker's engineers how long their assembly-instruction translator has left. The developer hard-coded January 22, 2027, after reading about Claude Opus 4.5's retirement. The translator, however, reaches the model through Claude Models on Google Cloud (Google managed).

The banner may be counting toward the wrong day. The Claude Opus 4.5 dates that Anthropic announced on November 23, 2026 applied to platforms that Anthropic operates, such as the Claude API. They didn't cover partner-operated platforms. Claude Models on Google Cloud (Google managed) and Amazon Bedrock are partner-operated and set their own retirement schedules, so the model's status and dates can differ there.

The developer should take the banner's date from the model table for Claude Models on Google Cloud (Google managed). The similarly named Anthropic managed offering on Google Cloud did get January 22, 2027.